**Applying to CVP as a solo researcher or bug bounty hunter**

A bug bounty hunter, open-source maintainer, or independent researcher who represents only themselves is limited to one of the three access tiers in Anthropic's Cyber Verification Program (CVP): Defense Access. Red Team Access and Specialized Access are for organizations only. Any of six plan types supports the Defense Access application, namely Pro, Max, Ultra, Team, Enterprise, or API. Such an applicant picks individual verification in the Verification Portal.